**Analyzing data in a chat and exploring the results**

Every week, a graduate student in soil chemistry copies measurements into scripts borrowed from a labmate, fixes the errors by hand, and opens the output in another program to look at it. He would rather describe the analysis in words and look at the results directly.

Claude Science fits this routine. It adds two things to Claude: plugins, which package skills, connectors, and commands, and interactive viewers. The student attaches his data files to a chat and asks for the analysis. Claude writes and runs code to analyze the data, and he explores the results in the viewers. Claude also sends him the figures, tables, and other files that it makes.

Claude can make mistakes in Claude Science, so he should check any result himself before he relies on it.